**Producing on-brand creative from approved templates in Claude**

Generating on-brand creative from approved templates is one of the tasks that a plugin in the Claude marketplace offers. Finding brand material is another: guidelines, assets and templates can all be searched by asking in plain language. Both abilities work with brand knowledge stored in Frontify, and both are described in the marketplace listing on claude.com for the Frontify plugin.